Reading back the labels that `claude-opus-5-6` assigned to a piece of feedback is the last step of a structured outputs request in Python, where Claude's reply follows a developer-supplied schema. Below, a Pydantic model defines the labels and the Python SDK's `client.messages.parse()` sends the request.

```python
from pydantic import BaseModel

client = Anthropic()


class Classification(BaseModel):
    category: str
    confidence: float
    tags: list[str]
    sentiment: str


feedback_text = "Great product, but the delivery was slow."
response = client.messages.parse(
    model="claude-opus-5-6",
    max_tokens=1024,
    output_format=Classification,
    messages=[{"role": "user", "content": f"Classify this feedback: {feedback_text}"}],
)

print(response.parsed_output)
```

The classification result comes from `response.parsed_output`.